A developer at a law firm is wiring three search boxes into an internal dashboard of Claude plugin usage: plugin, person and team. He needs to know what each box should send.

All three map to `filter[]` entries, written `dimension:value`, on the Claude API endpoint `GET /v1/organizations/analytics/plugins`, which requires the `read:analytics` scope.

- `plugin_name` matches case-insensitively, so he need not normalize capitalization.
- `user_id` takes a tagged user id (`user_...`), as emitted in responses.
- `rbac_group_id` takes the RBAC group's tagged id (`rbac_group_...`, as emitted in responses and by the spend-limits API) or a bare group UUID.

The group filter uses time-of-usage attribution. It matches users who held the group at any point during each covered UTC day. A paralegal who left the litigation group at noon still matches that group's filter for that day.